Fatima is building an internal dashboard that shows her logistics team what each agent run is doing. She needs the full list of states, and she has noticed that her tidy-up button cannot put away a run that is still busy.

A Claude Managed Agents session, meaning one run of an agent, has four statuses:

- `idle`: waiting. Sessions created without `initial_events` start here, and a run that finishes returns here.
- `running`
- `rescheduling`
- `terminated`: an unrecoverable error, or archived.

Because `idle` covers both a session that has not started and one that has finished, the status alone does not tell the two apart. She reads it from `.status` on `GET /v1/sessions/$SESSION_ID`.

Her button fails because a session cannot be archived while running. It must be interrupted first, with a `{"type":"user.interrupt"}` event, and then archived with `POST /v1/sessions/$SESSION_ID/archive`.